Every Monday, an e-commerce analyst named Tom assembles the same traffic and conversion figures from his company's Eulerian account, and his director then asks what the numbers mean. He would like the report to arrive on a schedule and to get help interpreting it.

The Eulerian Marketing Platform MCP, which connects Claude to a Eulerian Technologies account, covers both needs under its Analytics & Reporting features. Its Claude marketplace listing says Claude can query real-time and batch analytics data across any dimension or metric, run flat aggregate reports, schedule automated reports, and generate AI-powered insights from traffic and conversion data. Tom can ask in plain English for a flat aggregate report, have an automated report scheduled for the recurring figures, and request insights on the traffic and conversion data for his director.